A research group uses Claude Code every day to clean up analysis scripts. Their lab programmer, Mei, wants to run that work from a scheduled program, but she worries that a library version would send one prompt, get one reply and stop, leaving her to chain the steps by hand.

The Claude Agent SDK, for Python or TypeScript, does not work that way. When an agent starts, the SDK runs the same execution loop that powers Claude Code. Claude evaluates the prompt, calls tools to take action, receives the results and repeats until the task is complete. For Mei, one prompt can lead to reading a script, editing it and running it, with each tool result feeding the next decision. Her program starts the agent and reads the messages it yields, and the SDK handles the repetition.